**`--kill-session-after-min`**

`--kill-session-after-min` is a Claude Code self-hosted runner flag that acts as a backstop for runaway sessions. Give it a number of minutes above your longest expected session. This example sets the limit to 8 hours:

```bash
--kill-session-after-min 480
```

It is not the tool for reclaiming slots from conversations that have gone idle; `--release-idle-session-min` handles that job. Runners belong to self-hosted environments, in public beta on Team and Enterprise plans.